**Timeline: when ad data becomes usable under the ad-manager skill's rules**

The time thresholds in the diagnostics reference of the ad-manager skill (Anthropic's Small Business plugin) can be laid out from shortest to longest.

**7 days.** This is the minimum before judging a brand-new campaign, since ad platforms need a learning period.

**Two weeks.** Volume falling two weeks running puts a campaign in the Watch status. Spending with zero results for 14+ days puts it in the Problem status.

**3 weeks.** A change in cost per result becomes a real trend only after 3 consecutive weeks in the same direction.

**30 days.** A campaign may be paused after 30 days, or after 50 results if that comes first. Shifting budget between campaigns requires 30 days of both running.

**90 days.** The account's own trailing 90-day average is the baseline for status cutoffs.

**One year.** Claude is told to compare results with the same weeks last year when that data exists and to say when it does not. The reference holds that owners underestimate seasonality, and its example is that an HVAC (heating and cooling) account in a July heat wave is not the same account in October.

One minimum is set by volume instead of the calendar. A creative, or version of an ad, is declared a winner only when every variant has 1,000 impressions and 15 results.

Before a decision's minimum is reached, the skill directs Claude to state that the data is not enough to call it, to describe how things look so far, and to name what it would want before changing anything.